`Anthropic.BadRequestError` is thrown by the Claude TypeScript SDK when the Claude API treats a call as a bad request. The details are in `error.message`, which is suitable for logging, though not for deciding what type of error occurred. The class extends `Anthropic.APIError`, so its check belongs above the check for that base class.

```typescript
try {
  await client.messages.create({
    model: "claude-opus-5-6",
    max_tokens: 16000,
    messages,
  });
} catch (error) {
  if (error instanceof Anthropic.BadRequestError) {
    console.error("Bad request:", error.message);
  }
}
```